**Q: We capture `rawApiBodies` from Claude Desktop on third-party (3P) and want whole bodies, not cut ones. How do I pick the number, and is matching the collector's request limit to it enough?**

Use your own data. Find the largest `body_length` on the events where `body_truncated` is `"true"`, and set `otlpAttrMaxChars` (256 to 15,000,000 characters) slightly above it.

Matching the collector's limit one to one isn't enough. Its request size limit should be a few times the size of your longest body, because one export request can carry several bodies. The key also counts characters while the collector counts bytes, and one character can use more than one byte. Check too that your backend accepts attribute values of the new length before you raise the limit.